A new hire at a marketing agency inherits a folder of prompt templates. Every one wraps its content in angle-bracket labels and opens by declaring the AI an expert of some kind, and he wonders whether these habits are still required. The two habits are XML tags, which mark out parts of a prompt, and role prompting, which assigns a persona.

Anthropic's article "Best practices for prompt engineering for 2026" (November 10, 2025) covers both under the heading "Techniques you might have heard about". It says they were popular with earlier AI models and are less necessary with models like Claude. It does not call them useless: readers may still encounter them in older documentation or find them useful in specific situations. He can treat the tags and personas as optional, keeping them where a template has a particular reason for them.